The regular-rate scaffold is the back-pay method in Step 2a of the `wage-hour-qa` skill in Anthropic's employment-legal plugin. As the plugin's termination-review skill describes it, the scaffold puts §207(e) inclusions (non-discretionary bonuses, commissions, shift differentials) into the regular rate. It applies a 0.5× premium when straight time was already paid for overtime hours, and 1.5× otherwise. It adds liquidated damages under §216(b) and uses the statute of limitations under §255(a), which is 2 years, or 3 years for willful cases.